**Should old reminders be cleaned out of the history?**

No. After a Claude agent has been asked for a progress update, it may look tidy to strip the spent reminder from the conversation, but the entry should be kept in `messages`. With it there, prompt cache matches continue and later thinking blocks remain valid. The instruction doesn't need deleting to expire, because it was written to apply only until the next user message. That expiry comes from the field `"clear_at": "next_user_message"`, which marks a turn-scoped system message, a Claude API beta enabled with `mid-conversation-system-clear-at-2026-08-21`.